# Worked example: adding a credential without replacing `claude.yml`

A maintainer's github.com repository already uses the Claude Code GitHub Action, the GitHub Action that runs Claude Code in workflows. The team has edited its `claude.yml` workflow file and wants to keep those edits while configuring the authentication secret.

Two setup paths exist. Manual setup means installing the app, adding the secret, and copying the workflow file by hand, while quick setup has `/install-github-app` handle the secret and workflow files. Either needs admin access to the repository, which the maintainer has. She takes the quick path.

**The workflow step looks different.** Because `claude.yml` is already present, Claude Code shows an update prompt where the workflow list would normally be. She selects **Skip workflow update (configure secrets only)**, which keeps her file.

**The credential step.** Her Claude Code has no API key, so it asks her to either paste one or create a long-lived token with her Claude subscription. She creates the token, and Claude Code saves it under the default secret name `CLAUDE_CODE_OAUTH_TOKEN`. A pasted API key would have been saved as `ANTHROPIC_API_KEY`. Had Claude Code already held an API key, the question would not have appeared and that key would have been used.

**No pull request.** Having kept her workflow file, she skips the step of creating and merging a pull request.

**An older review workflow.** The repository also has a pull request review workflow file made before v2.1.229. Updating it takes two additions: `--comment` on its `prompt` line, and the `claude_args` line found in the review example of the Claude Code GitHub Actions documentation.